**Working with a Zoom meeting that already exists**

Once a Zoom meeting has been created, further REST calls address it by its meeting ID under `https://api.zoom.us/v2/meetings/{meetingId}`. The Meeting Automation guide in the Zoom plugin, a partner-built Claude plugin in Anthropic's knowledge-work-plugins repository, shows several such calls, and the HTTP method and path differ with the purpose.

Edits to the meeting itself use `PATCH` on that address. The body can change `topic`, `start_time` and `duration`, and it can carry a `settings` object. Among the settings are `host_video`, `participant_video`, `join_before_host`, `waiting_room`, `mute_upon_entry` and `auto_recording`. The last of these accepts `'local'`, `'cloud'` or `'none'`.

Adding co-hosts is the same kind of `PATCH`. The guide puts the co-hosts' email addresses, joined by semicolons, in `settings.alternative_hosts` and sends `alternative_hosts_email_notification: true` with them. It attaches a timing condition: co-hosts have to be in place before the meeting starts.

Registrants, the people signed up for the meeting, have their own paths beneath the meeting. Reading them is a `GET` on `/registrants` with a `status` query parameter of `pending`, `approved` or `denied`, and the array arrives in the response's `registrants` field:

```javascript
const response = await axios.get(
  `https://api.zoom.us/v2/meetings/${meetingId}/registrants?status=${status}`,
  { headers: { 'Authorization': `Bearer ${accessToken}` }}
);
return response.data.registrants;
```

Deciding on a registration is a `PUT` on `/registrants/status`. Its body pairs an `action` of `approve`, `deny` or `cancel` with a `registrants` array whose entries take the form `{ id: registrantId }`.